**I'm new to Claude Code. If I point it at a second folder outside my project, does it pick up the skills in there or just get to read the files?**

It picks up the skills. When you add a directory with the `--add-dir` flag or the `/add-dir` command, Claude Code loads three folders from it:

```text
.claude/skills/
.claude/commands/
.claude/agents/
```

This loading depends on the `project` setting source, which is on by default. Three things each restrict it further: a `strictPluginOnlyCustomization` policy, bare mode, and the `--safe-mode` flag. If an added directory's skills, commands or agents don't appear, check whether the `project` setting source is off or one of those three is in effect.